**Editing clinic: four drafts of an Agent Skill description**

The `description` field in an Agent Skill's `SKILL.md` frontmatter must say what the Skill does and when Claude should use it. It also has to be non-empty, free of XML tags, and no longer than 1,024 characters. The neighboring `name` field has a limit of 64 characters and the same ban on XML tags. The drafts below are for a custom Skill named `pdf-processing`.

*Draft 1:* `Extract text and tables from PDF files.`
This gives the function only. Nothing states when the Skill applies.

*Draft 2:* `Use when the user mentions PDFs.`
This gives the trigger only, which also falls short of the requirement.

*Draft 3:* `<task>Extract text from PDFs</task> Use for PDF files.`
Both parts are present, but the XML tags are not permitted.

*Draft 4* covers function and trigger in plain text, far below the length limit:

```markdown
---
name: pdf-processing
description: Extract text and tables from PDF files, fill forms, merge documents. Use when working with PDF files or when the user mentions PDFs, forms, or document extraction.
---
```

This custom Skill is distinct from Anthropic's pre-built `pdf` Skill, which generates formatted PDF documents and reports. Before writing a document Skill of your own, compare the task with the other pre-built options as well. The `pptx` Skill creates presentations, edits slides, and analyzes presentation content. The `xlsx` Skill creates spreadsheets, analyzes data, and generates reports with charts. The `docx` Skill creates Word documents, edits content, and formats text. These pre-built Skills are available on claude.ai, the Claude API, and some cloud platforms, and they are not available in Claude Code.